**Retiring an operator account: change it or archive it?**

*We're rotating service accounts. For the one that operates our Linked billing app, is archiving any worse than selecting a replacement?*

Much worse. The operator service account is the identity that bills your linked customers in Linked billing (beta).

- **Change:** The new operator can still bill linked customers, unless you turned off operator-only authentication, which lets only customers' own access tokens bill. Only the customers whose tokens you use have to link again.
- **Archive:** Nothing can bill as your app, and `auth.claude.com` refuses every code exchange, until the app has a new operator. You then have to unlink every customer in the Claude Console, and each one links again.

Both disrupt linked customers, but an archive reaches all of them.